**Worked example: a multi-language team leaves Claude Models on Google Cloud (Google managed)**

A retailer runs several services against Claude Models on Google Cloud (Google managed) and wants them on Claude Models on Google Cloud (Anthropic managed), where Anthropic runs the Claude API. With the account and access set up and the SDK packages installed, the team goes through its code.

**Clients.** The Go service drops `vertex.WithGoogleAuth()` for `googlecloud.NewClient()`. The Java service moves from `VertexBackend` to `GoogleCloudBackend`, and the C# one from `AnthropicVertexClient` to `AnthropicGoogleCloudClient`. The PHP storefront replaces `Anthropic\Vertex\Client` with `Anthropic\GoogleCloud\Client`. A Ruby job changes `Anthropic::VertexClient` to `Anthropic::GoogleCloudClient`, and a Rust worker uses `google_cloud::Client` where it had `vertex::ClientBuilder`.

**Model IDs.** A search for `@` in model configuration finds `claude-haiku-4-5@20251001`. That model is earlier than Claude 4.6, so the team writes `claude-haiku-4-5-20251001`, with a hyphen before the snapshot date.

**Features.** The team lists each feature its code uses and checks it against the feature support of the Anthropic managed offering.

**Location.** The Java service calls a regional endpoint today. Regional and multi-region endpoints both call for a check of which location the Anthropic managed offering uses, so the team makes that check before moving the service.

**Testing.** A test request succeeds, and its response includes the `request-id` header that successful responses from the Anthropic managed offering carry. The team then runs its own code and reviews the offering's rate limits ahead of moving production traffic.